**Question:** Our deployment fills `anthropic-version` from an environment variable, and sometimes the variable is blank. I figured the Claude Compliance API treats a blank header as if I hadn't sent one. True?

**Answer:** No, these are two separate cases. An empty `anthropic-version` value is handled like a version that isn't available: every Compliance API endpoint answers with a 400 `invalid_request_error`. The message repeats the value that you sent, so you can see what actually reached the server. With the unavailable value `2026-10`, it reads:

```text
anthropic-version: "2026-10" is not a valid version
```

Omitting the header is the other case, and only some endpoints answer that with `anthropic-version: header is required`. Make sure the variable always holds an available API version before you send the request.